MCP TypeScript SDK V2 is the SDK version that Inspector Core, the shared-code layer of the redesigned Model Context Protocol (MCP) inspector, is meant to run on. The Inspector V2 Working Group charter makes this its seventh and last success criterion, with a target of the end of Q3. The date is conditional, because the milestone is gated by the TypeScript SDK Working Group's delivery schedule.